**Keeping an agent's working set small**

A long-running agent faces two risks as its context grows: a rejected request on a 200K-token model, and weakening recall on a 1M-token model. Both are avoided when the working set, meaning the content held in active context, stays small and the window never fills. The Claude Cookbook (March 20, 2026) covers three ways to achieve this, all supported in Anthropic's API. Summarizing the conversation is compaction, dropping old re-fetchable tool output is tool-result clearing, and writing notes to persistent external storage is memory.